Multiagent orchestration is a Claude Managed Agents feature that Anthropic introduced at Code w/ Claude SF 2026. It lets a lead agent delegate to specialist subagents, which work in parallel on a shared filesystem. Every subagent has its own model, prompt, and tools. Developers can trace the whole flow in the Claude Console.